**Which class runs one-click actions in the email-agent demo**

A one-click action in the email-agent demo (anthropics/claude-agent-sdk-demos repository) has two parts: a template, made of a config and a handler function, and an instance, which the agent creates with specific parameters. One object must read the templates, remember the instances, run them and record every run. It does this by holding template IDs mapped to `{ config, handler }` in a Map called `templates`, and instance IDs mapped to `ActionInstance` values in a Map called `instances`, both in memory. The Actions Specification (v2) calls this TypeScript class `ActionsManager` and places it in `ccsdk/actions-manager.ts`.